**Will changing the default model disturb what users already chose, and does it reach our other Claude tools?**

*We're about to change `defaultModel` in Claude Desktop on third-party (3P). People have picked their own models, and some also use the Microsoft 365 add-in and Claude Code in a terminal.*

Expect a possible one-time reset: changing `defaultModel`, the key that sets the default model when no `inferenceModels` list is configured, can replace the models that users chose earlier, once.

The other tools aren't affected by it. The key has no effect on the Claude add-in for Microsoft 365, and none on Claude Code run in a terminal.